An orchestra's personnel office wants a view-only Python page with a table of Claude invitations, where clicking a row opens that invitation's details. Nothing is sent or cancelled from it, so the developer wants a key without write access.

For a Claude Enterprise organization, both Admin API reads need the `read:members` scope on an Enterprise Admin API key. The table comes from `GET /v1/organizations/invites`, and the detail view from `GET /v1/organizations/invites/{invite_id}`, which returns one invite by ID:

```python
import anthropic

client = anthropic.Anthropic()

for invite in client.organization.invites.list(limit=20):
    print(f"{invite.id}: {invite.email} ({invite.status})")

invite = client.organization.invites.retrieve("invite_01QrStUvWxYzAbCdEfGhIj")
print(invite.email, invite.status)
```

The list is iterated directly with a `for` loop. A key with the read-only `read:org_audit` scope can call these two `GET` endpoints as well. Creating or withdrawing invites would need `write:members`.